Priya, a market analyst, needs profiles of twelve competitors. Her workaround has been twelve separate conversations, plus restarting whenever a long one ran out of room or timed out, and stitching the pieces together by hand.

Claude Cowork, available on paid Claude plans, suits work of this shape. Through sub-agent coordination, Claude breaks complex work into smaller tasks and coordinates parallel workstreams to finish them, running them in parallel when appropriate. Cowork also supports long-running tasks, so Claude can work on a complex job for extended periods without conversation timeouts or context limits interrupting progress.

Priya selects "Cowork" in the message box and describes the whole comparison as one outcome. She can see what Claude is planning and doing throughout, steer when it matters, or let it run independently.